**Worked example: a week with the leave-tracker skill**

Consider an in-house employment attorney who uses the Employment Counsel plugin (`employment-legal`) from Anthropic's GitHub repository anthropics/claude-for-legal. The plugin's `leave-tracker` skill checks open employee leaves that have hard legal deadlines.

**Before the week begins.** The attorney wants the check to happen regularly, but Claude Code agents do not self-schedule. Automating it would take a separate integration, for instance a calendar reminder or a cron job (a task that an operating system runs on a timer). The attorney follows the skill's recommendation and creates a Monday-morning reminder.

**Monday morning.** When the reminder goes off, the attorney types:

```
/employment-legal:leave-tracker
```

Following the skill's instructions, Claude loads the `leave-tracker` agent and runs the full workflow. Suppose that one open leave has a certification deadline that needs action and the rest need nothing. The skill calls for an alert on that one leave, saying what has to be done and why, while each clean leave is reduced to a single summary line. A status board is deliberately not what the skill produces.

**Later in the week.** A question arises about which leaves are approaching exhaustion. There is no need to wait for the next Monday. Weekly use is the intended routine, yet the skill is equally meant for whenever the attorney needs to know which leaves have upcoming designation, certification, or exhaustion deadlines, so the attorney runs the same command again.

On both days the output is a draft for attorney review, and the decision stays with the lawyer.